A batch request with `max_tokens` above 128,000 can be submitted with the extended output beta header `output-300k-2026-03-24` and still turn out to have failed, possibly with no visible error before the batch finishes. That is the outcome in the Message Batches API when the model is Claude Opus 5.6 or Claude Sonnet 5.6. Requests to those two models need to stay at or below 128,000 output tokens.